**`claude remote-control --continue` and `ListAgents` labels**

`claude remote-control --continue` resumes the most recent Remote Control session, Remote Control being the Claude Code feature that links a session to clients such as a phone or claude.ai/code. Claude Code 2.1.229 documented the command:

```
claude remote-control --continue
```

The `ListAgents` tool, which lists sessions, changed in that release too. It began marking disconnected Remote Control sessions as `offline` and labeling the user's cloud sessions as `cloud`.